**Q: With several MCP tasks in flight, how does anyone tell which messages belong to which task?**

Each message carries a tag in `_meta`. SEP-1686 (Tasks), the Model Context Protocol proposal created 2025-10-20, says all requests, notifications and responses related to a task MUST include the `modelcontextprotocol.io/related-task` key, set to an object whose `taskId` matches the task:

```json
"_meta": {
  "modelcontextprotocol.io/related-task": {
    "taskId": "786512e2-9e0d-44bd-8f29-789f320fe840"
  }
}
```

For example, when a task-augmented tool call depends on an elicitation, that elicitation MUST share the same related task ID as the tool call's task. This key differs from `modelcontextprotocol.io/task`, which is used to create a task. SEP-1686 is kept as a historical record of the experimental tasks feature in the `2025-11-25` specification.